The Tone-by-Context Matrix of the Brand Voice plugin's guideline template, from Tribe AI for Claude Cowork, includes rows for social media, customer success and internal comms. Social media gets low-medium formality, high energy and low technical depth ("Brevity and personality"). Customer success gets medium formality, warm energy and medium depth ("Empathy and competence"). Internal comms get low formality, medium energy and a depth that varies ("Authentic, less polished").